**My logging code reads `id` from delete responses, but it's missing when I remove a plugin installation setting. What identifies the thing I deleted?**

Installation settings in the Claude Enterprise Plugins API have no `id`. Each is addressed by a composite key, the pair of `plugin_id` and `target`, and the response to `DELETE /v1/organizations/plugins/{plugin_id}/installation_settings/{target}` carries that pair with `type` set to `plugin_installation_setting_deleted`. Removing a group's setting returns:

```json
{
  "type": "plugin_installation_setting_deleted",
  "plugin_id": "plugin_01Hq3vX8kZcN2mB7pR4tY9wL",
  "target": { "type": "rbac_group", "rbac_group_id": "rbac_group_01F3xQqQzXyWvUtSrQpOnMlK" }
}
```

When you remove the organization-wide setting instead, `target` is `{"type": "organization"}`. Log `plugin_id` and `target` together to record which setting was removed.